**Two sources of refusal in Claude Managed Agents**

A tool call can be refused by the server or by your application, and the agent is handed different text in each case. When the server refuses a high-risk call under the `auto` policy, the tool result reads `Permission to use {tool_name} has been denied.` and is flagged `is_error: true`. When your application refuses a paused call, it sends `user.tool_confirmation` with `"result": "deny"` and can choose the words, for example "Read .env.example instead". Those words reach the agent as the rejected tool result, and the optional field that holds them is `deny_message`.